Someone tracing when a Claude artifact's audience widened or narrowed will not find that history among publish events. The Compliance API keeps the two apart in the feed at GET `/v1/compliance/activities`: publishing a version is logged as `claude_artifact_published`, while a change to who can access the artifact gets its own record. That separate record has the type `claude_artifact_sharing_updated`.